**`token_type`, lifetime, and scope of a billing access token**

`token_type` is `Bearer` for the access token of a `billing:attribution` connection in Claude Platform OAuth (beta). The token lasts up to 1 hour, and `expires_in` reports the seconds left, at most `3600`. Both the `authorization_code` grant and the `refresh_token` grant return `scope` as `workspace:inference`, not the scope that the app asked for.